While registering hikers from a trail-planning app with Anthropic, a developer puts country, signup time and subscription tier together in one flat object and wonders whether that layout is right.

For a Claude Platform user profile, the record that identifies one end customer's Claude API traffic, the `POST /v1/user_profiles` body separates these. Facts about the customer belong in the optional `external_user_details` object. The tier goes in `metadata`, which is its own top-level object:

```json
{
  "external_user_details": {
    "entity_type": "individual",
    "country": "ES",
    "reference_id": "hiker-3307",
    "onboarded_at": "2026-03-15T10:00:00Z",
    "account_status": "active",
    "email_hash": "8fac453d04351152e705c17d1ce2a0f079400e2a0edf662e97d803427fd608c9"
  },
  "metadata": {
    "plan": "pro"
  }
}
```

None of these fields is mandatory, so a hiker with no known country can be registered without it. This fuller body and an empty `{}` both return the profile with its `uprof_` ID, which the app then sends on that hiker's requests.